Amara's first agent on the Claude API was written on the assumption that each reply holds a single tool request, so it grabs the first one it finds and ignores the rest. Now that her farm-advice app has both a rainfall tool and a market-price tool, some replies contain two.

The fix is one rule that covers every case. A tool request arrives as a `tool_use` block in the assistant turn, and the answer goes back as a `tool_result` block whose `tool_use_id` matches that request's `id`. Whether the turn holds one `tool_use` block or several, the client should answer every one of them with a matching `tool_result`, place all those results in a single user message, and then continue the conversation. Since parallel tool use is on by default unless `disable_parallel_tool_use` is set, Amara's loop should gather all the blocks rather than only the first.